**Archiving a vault credential versus deleting it in the Claude API**

Archiving a credential stored in a vault and deleting it are handled by two different Claude API calls. For archiving, the request is `POST /v1/vaults/{vault_id}/credentials/{credential_id}/archive`. For deleting, the request is `DELETE /v1/vaults/{vault_id}/credentials/{credential_id}`, with no suffix after the credential's identifier. Within the beta Vaults API, the two operations are named Archive a Credential and Delete a Credential respectively.